**Motley AI and the Governed Semantic Layer**

Motley AI is a plugin in the Claude marketplace for working with business data. Its users query that data through a semantic layer of shared metric definitions, and they build dashboards, reports and automations from live data.

A semantic layer, in Motley's case, is a body of agreed definitions placed over a connected business database. The plugin gives Claude a governed layer of this kind with three components. Shared metric definitions state how a figure such as revenue or active customers is computed. Dimensions and table relationships make up the rest of the layer, so that the definitions sit alongside the structure of the data they describe.

The plugin's marketplace listing explains what the layer is for. According to the listing, Claude "answers questions with those definitions instead of writing one-off SQL, so numbers stay consistent and you can see how each one was calculated." One-off SQL here means a query written for a single question. The listing therefore names two results of relying on shared definitions. The first is consistency of the numbers, and the second is that a user can see the calculation behind each figure.

Beneath the product is a component called SLayer. Motley is built on SLayer, which is Motley's own semantic engine and is open source. The two names refer to different things: Motley AI is the plugin that a user adds to Claude, and SLayer is the engine on which Motley is built.